`BetaSelfHostedWorkHeartbeatResponse` is the object that the Claude API's beta Record Heartbeat endpoint returns after recording a heartbeat for a work item in a self-hosted sandbox environment. It has five fields: `type`, whose value is `"work_heartbeat"`; the string `last_heartbeat`; the boolean `lease_extended`; `state`; and the number `ttl_seconds`. A 200 response has this shape, shown with sample values:

```json
{
  "last_heartbeat": "last_heartbeat",
  "lease_extended": true,
  "state": "queued",
  "ttl_seconds": 0,
  "type": "work_heartbeat"
}
```